**Telling Claude that a desktop action didn't work**

If your application cannot capture the screen, Claude learns about it through the answer to that call. Write a brief explanation, reference the call's ID, and send the block in a message with the `user` role. In this Python example, `block` is the `tool_use` block that failed.

```python
message = {
    "role": "user",
    "content": [
        {
            "type": "tool_result",
            "tool_use_id": block.id,
            "toolset_name": "computer",
            "content": "Error: Failed to capture screenshot. Display may be locked or unavailable.",
            "is_error": True,
        }
    ],
}
```

The field that signals failure for the Claude API's computer use tool, `computer_toolset_20260801`, is `is_error`.